**`client.messages.batches.list` and pagination**

`client.messages.batches.list` calls the list endpoint of the Claude Message Batches API from the Python SDK and returns the Message Batches in your Workspace. The endpoint splits its results into pages. Iterating over the call handles that for you, because the SDK requests further pages whenever they are needed, so the loop below covers all batches rather than only the first page.

```python
import anthropic

client = anthropic.Anthropic()

# Automatically fetches more pages as needed.
for message_batch in client.messages.batches.list(limit=20):
    print(message_batch)
```